An engineering manager is putting together a learning afternoon for his team and wants to know, before he adds a recorded session to the agenda, whether the people speaking actually build products or only talk about them.

For "Building Agents with Claude Opus 4.8: Live Demos with Letta and Browserbase," the lineup answers that. Two speakers come from companies building on the model: Charles Packer, CEO and co-founder of Letta, and Shrey Pandya, growth engineer at Browserbase. The third, Omeed Mariani, works in Applied AI at Anthropic and is a member of its technical staff. Anthropic describes all three as people who work with Claude Opus 4.8 every day. The manager can therefore tell his team that they will hear from a startup chief executive, a growth engineer and someone from the company that makes the model.